**Q: Our agent framework builds the prompts. I'd like advisor guidance to stay under about 100 words using prompting alone. What do I inject, where, and how often?**

For the Claude API advisor tool (beta, type `advisor_20260301`), the most effective placement Anthropic tested is a line in the user message, addressed to the advisor model that your executor model consults:

```text
(Advisor: please keep your guidance under 80 words. I need a focused starting point, not a comprehensive plan.)
```

Have the framework prefix that line once and leave it in place. The number is 80 rather than 100 on purpose: the word limit is a soft constraint, and the advisor can go over it. Ask for roughly 80 percent of your true ceiling, so a real limit of 100 words becomes a request for 80.